**Should you type the tunnel ID into the client config?**

No. For a Claude Enterprise MCP tunnel on Docker Compose, the placeholder stays literal: `relay.tunnel_id: ${TUNNEL_ID}`. The other reference values tell the tunnel client to read its connect token from `/etc/tunnel-client/connect-token` (`relay.token_file`) and to reach the proxy at `http://mcp-proxy:8080` (`proxy.url`) with `proxy.allow_non_loopback: true`. They also set `drain_timeout: 60s`. The part that you edit is `servers`, the list of your route names. All of these belong in `config/tunnel-client.yaml`, whose permissions you set together with those of the proxy config:

```bash
chmod 644 config/*.yaml
```